Claude Max includes five times the usage of the Claude Pro plan. The multiplier applies to two windows: usage every five hours and usage every week. This larger capacity is meant to reduce interruptions and allow deeper, more extensive work with Claude. Max still has usage limits, and a subscriber who needs more than it provides can look to the Ultra plan.